Before LP (limited partner) statements are distributed, auditing them is the role of the Statement Auditor. Accruals, roll-forwards and variance commentary belong to the Month-End Closer. Finding breaks, tracing their root cause and routing for sign-off is what the GL (general ledger) Reconciler does. Ingesting GP (general partner) packages, running the valuation template and staging LP reporting is the Valuation Reviewer's work. Anthropic's Claude for Financial Services repository, `anthropics/financial-services`, lists all four under "Fund admin & finance ops."